# Change request template: renewing the certificate of an Argo CD-managed MCP tunnel

**Scope.** A Claude Enterprise MCP tunnel that uses our own certificates. The install is managed with Argo CD and is named `docs-tunnel`.

**Which instructions we follow.** Installs managed with Argo CD or `kubectl apply` (including Kustomize) use the Helm instructions wherever the tool has none of its own. Unless a step says otherwise, Helm commands use `values.yaml` and the name `mcp-tunnel`. Because this install has another name, `docs-tunnel` takes the place of `mcp-tunnel` in each step and command.

**Preparation.** Issue both a new `tls.crt` and a new `tls.key` from our certificate authority, meeting the server certificate requirements.

**Go/no-go.** Proceed only when the certificate check gives all three results: trust, hostnames and key. With any one missing, compare both certificates with the certificate requirements and issue a server certificate that passes.

**Change.** From the directory with the new files, update the `tunnel-tls` Secret that `serverCertSecret` names. The default command uses `-n mcp-tunnel` twice, and both are substituted here:

```bash
kubectl -n docs-tunnel create secret generic tunnel-tls \
  --from-file=tls.crt --from-file=tls.key --dry-run=client -o yaml |
  kubectl -n docs-tunnel patch secret tunnel-tls --patch-file /dev/stdin
```

Both files must reach each install, so any other install of this tunnel gets them too, under its own name.

**Verification.** Read the `mcp-proxy` log on each install and look for `TLS certificate reloaded` within 2 minutes of writing the files.

**Exception.** If the pods are in `Init`, delete them so that they restart. The log check is skipped in that case.